Yuki's team writes only Python, so their security group saw no reason to let JavaScript package traffic through the firewall. Then a Claude Code plugin failed to install, and a tool server that starts with `npx` wouldn't come up.

Claude Code needs `registry.npmjs.org`, the npm package registry, in three cases:

- Plugin installs, both fetching npm-source plugin packages and installing plugins' Node.js package dependencies.
- MCP servers that are launched with `npx`.
- npm and bun installs of Claude Code itself.

The first two cases have nothing to do with the project's language or with how Claude Code was installed, which is why Yuki's team ran into them. She asks for `registry.npmjs.org` in the proxy configuration and firewall rules. For npm and bun installs of Claude Code, the host is needed unless the organization mirrors the registry.